Whether a project calls claude-sonnet-5, claude-sonnet-5-5 or claude-sonnet-5-6, it can give the model hands-on access to text files. So can projects on claude-fable-5, claude-fable-5-1, claude-fable-5-2, claude-haiku-5-5, claude-opus-5, claude-opus-5-5 or claude-opus-5-6, along with those on claude-mythos-preview, claude-mythos-5, claude-mythos-5-1 or claude-mythos-5-2. Several Claude 4-series models qualify too. All of them support the Claude Platform text editor tool, named `str_replace_based_edit_tool` in requests.